# Questions about sizing and naming the replacement install of an MCP tunnel

In Claude Enterprise, an MCP tunnel gets a new certificate option when a second install, set up with that option, replaces the running one. These answers cover how to prepare that second install.

**We run one default Helm install. What replica count does the new one get?**
Set its `gateway.replicaCount` to `1`. A default Helm install accounts for two tunnel clients (pods and hosts), and all installs together may have at most three.

**What if three tunnel clients are already running on Helm?**
Make room before adding anything. Reduce the count on one existing install and apply that change, and only then add the second install.

**Our tunnel has two added hosts. Does that matter?**
Yes. Remove one of the two added hosts first, so that the tunnel remains within three clients when the second install connects.

**Can the new install reuse the name and folder of the old one?**
No. Choose another install name, and use it in every step and command that concerns the second install. Work in a new directory as well, which keeps the first install's files from being overwritten.

**Is there a shortened setup for a replacement?**
The second install goes through the Helm setup or the Docker Compose setup from start to end, as another install of an existing tunnel. It uses the new certificate option and any replica count that you chose.

**Must the Helm install stay at one replica afterward?**
It doesn't have to. After the first install has been removed, you can raise the second install's `gateway.replicaCount` to the value that the first install had and apply the change. That step is optional.